**Q: I run a lot of analyses with Claude Science and keep forgetting to kick off a check afterward. Is manually starting a review the only way, or can it happen on its own? And is there a catch?**

Manual isn't the only way. Claude Science gives you two options for having Claude check its work after it has run code. You can run the Reviewer yourself from the chat's activity panel, or you can turn on auto-review. The catch with auto-review is cost in usage: it draws down your usage faster. If you often forget, auto-review may be worth that; if you're watching your usage, run the Reviewer when you want it. One exception: auto-review doesn't run in Cowork, where you select **Review** in the task's side panel instead.